"Quick Probes" in the Video SDK macOS runbook, a file of the partner-built Zoom plugin for Claude, names three short tests for a Zoom Video SDK app. The first passes when token issuance and the join flow succeed once end-to-end. The second passes when audio/video publish-subscribe operations complete with the expected callbacks. The third passes when leaving and rejoining works without leaked listener or stream state.